# Worked example: one branding session in the AskUserQuestion previews demo

Dana starts the AskUserQuestion HTML previews demo, a TypeScript sample for the Claude Agent SDK, and keeps the terminal beside her browser.

```bash
npm run dev
```

She opens http://localhost:5173 and clicks **Run** on the prefilled branding prompt. The server writes each stream event to the terminal, and she sees `[stream] system/init`. Later the line `block: tool_use (AskUserQuestion)` appears, which marks a call to the tool that Claude uses for clarifying questions.

A set of cards shows up in the browser, each with a rendered mockup. The React client takes an option's preview HTML, sanitizes it with DOMPurify and inserts it through `dangerouslySetInnerHTML`. For an option that has no preview, the client shows a card with only the label and description. Dana clicks a purple palette, the browser sends that label to the server, and the run proceeds. On a later question none of the cards suits her, so she types her own answer.

After the last question the final plan is displayed and the run ends. Dana would like to add "actually make the purple darker", but the demo covers a single prompt-to-plan flow and takes no follow-up messages.

To allow that conversation, she switches the server to the SDK's streaming input, which lets the user continue after the final plan. Her edit concerns how prompts are fed in. The `canUseTool` handler, which forwards questions to the browser and waits for the pick, stays as it is.